An organization's announcement in Claude Desktop on 3P can appear in one of two places: as a card on the start screens of Claude and Code, or as a dialog that covers the whole window. The card is what users get when nothing is specified. To choose the dialog, set the `placement` attribute of `organizationAnnouncement` (supported since version 5.1231.0) to `modal`; the value for the card is `inline`.